**Updating the latest results without searching the history**

A ski resort's assistant runs snowpack forecasts in the background. To update a result that Claude hasn't replied to, its developer scans backwards through the message list and edits nested blocks by index.

Anthropic's Python example of an async tool loop on the Messages API needs only a dict, `last_results`, keyed by `tool_use_id`. Storing a non-empty response clears it. While it still has entries, no response has followed those results, so `add_results` pops the last message and rebuilds it. A newer result overwrites the older one under the same key.

```python
last_results: dict[str, ToolResultBlockParam] = {}


def add_response(content: list[ContentBlock]) -> None:
    if content:
        messages.append({"role": "assistant", "content": content})
        last_results.clear()


def add_results(results: list[ToolResultBlockParam]) -> None:
    if last_results:
        messages.pop()
    for result in results:
        last_results[result["tool_use_id"]] = result
    messages.append({"role": "user", "content": list(last_results.values())})
```

With an empty dict, nothing is popped and a new `user` message is appended. Both types come from `anthropic.types`.